**Claude Tag's identity in a Slack channel**

Claude Tag, in beta on the Team and Enterprise plans, works under its own identity when it acts in a Slack channel. It does not act as the person who tagged @Claude. The access it uses is attached to that channel's scope. As the beta stands, Claude carries the channel's access no matter who is talking to it, which gives everyone in the channel the same capability.